**I wrote an Agent Skill, walked through the security checklist myself, and attached my test queries. My lead still won't approve it. What's missing?**

An independent reviewer. Enterprise governance for Agent Skills calls for separation of duties, which means authors should not review their own Skills. Your walkthrough doesn't meet that, so someone else needs to perform the security review using the review checklist. The checklist includes steps such as reading all content in the Skill directory, running scripts in a sandboxed environment, and checking for hardcoded credentials.

You were right to attach queries, since an evaluation suite is also required before approval. It should have 3–5 representative queries. Your remaining responsibility as author is to have followed Skill authoring best practices when building it.